**`_jsonable` in the MongoDB fraud review cookbook (Python)**

`_jsonable` is a recursive helper in the Claude Cookbook fraud review agent for Claude Managed Agents and MongoDB Atlas. It makes MongoDB values safe for JSON, the format in which custom tool results return to the agent. Dicts, lists and tuples are walked recursively, `datetime` values become ISO strings, basic scalars and `None` pass through, and everything else is stringified.

```python
def _jsonable(value):
    if isinstance(value, dict):
        return {k: _jsonable(v) for k, v in value.items()}
    if isinstance(value, (list, tuple)):
        return [_jsonable(v) for v in value]
    if isinstance(value, datetime):
        return value.isoformat()
    if isinstance(value, (str, int, float, bool)) or value is None:
        return value
    return str(value)
```